**Model availability depends on location**

Not every Claude model on Google Cloud's Agent Platform (formerly Vertex AI) is served in individual regions. Some are limited to the `global` location or to multi-region ones like `us` and `eu`. Before running such a model in Claude Code, compare its availability with the location you configured, and make sure its status in Model Garden is Enabled. These are the items to review when Claude Code returns a 404 saying "model not found".